**Spreadsheet audit: the cell that hard-codes a 10% cache read**

A finance analyst built a sheet comparing Claude models and computed every prompt cache read, meaning input served from a previously cached prompt, as 10% of the base input price. That formula is right for Claude Haiku 5.5 and wrong for the other rows, because the percentage depends on the model.

| Model | Base input / output per million tokens | Latency | Cache read rate | Cache read per million tokens |
| :-- | :-- | :-- | :-- | :-- |
| Claude Sonnet 5.6 | $2 / $10 | Fast | 5% | $0.10 |
| Claude Opus 5.6 | $4 / $20 | Moderate | 5% | $0.20 |
| Claude Fable 5.2 | $8 / $40 | Moderate | 2.5% | $0.20 |

The uncorrected sheet doubled the read price for Claude Sonnet 5.6 and Claude Opus 5.6 and quadrupled it for Claude Fable 5.2. If more rows are added, Claude Opus 5.5 and Claude Sonnet 5.5 take 5%, while Claude Fable 5.1, Claude Mythos 5.2 and Claude Mythos 5.1 take 2.5%.

The Claude Haiku 5.5 row needs a different repair. The prompts being modeled are about 300,000 tokens long. They fit, since Claude Haiku 5.5 and the three models above each have a 1M token context window and a 128K max output, but they belong to the tier for prompts over 100,000 tokens. Per million tokens, that tier charges $0.50 for input, $2.50 for output, $0.625 for a 5-minute cache write, $1 for a 1-hour cache write and $0.05 for a cache read. The 10% rate holds there too: $0.05 is a tenth of $0.50.